`ant beta:organization` is the command group in Anthropic's `ant` CLI that gives terminal access to the Admin API, the interface for managing an Anthropic organization's members, workspaces, API keys and related settings. Its counterpart in code is `client.beta.organization`, which every Anthropic SDK provides in releases from August 26, 2026 on. Both names carry `beta`, so the Admin API is reached through the beta namespace in the SDKs and in the CLI.